A telecom company's provisioning service stamps a region label on Claude projects. Its developer gave the service a credential that can only write labels, and assumed that it would never see existing ones. Then the service's logs showed every label on each project it touched, including team and product.

This is how project tags behave in the Claude Admin API (beta, header `ce-project-tags-2026-10-09`). An Admin API key with only the `write:project_tags` scope still sees a project's tags. The reason is the response: each request that sets or removes tags returns all of the project's tags, including ones that the request didn't mention.

Those requests go to Update Project Tags, `POST /projects/{claude_project_id}/tags` under `https://api.anthropic.com/v1/organizations/apps`. The developer should treat this scope as giving sight of a project's tags. The service can also read the response to confirm the project's full set of tags after its change.